**Too many tunnel clients on one MCP tunnel, apparently. Can we just sit at the max on Helm? Claude Enterprise.**

First make room. When the tunnel client's log shows `relay reports this tunnel at capacity`, stop a tunnel client that you don't need and keep the total below the tunnel maximum. On Helm, one way is to lower `gateway.replicaCount` in `values.yaml` and apply the change.

Running exactly at the limit is possible, but it takes one more adjustment: a Helm install that has to stay there needs a different rollout strategy. Change it if dropping below the maximum isn't an option for you.